Graceful exit or forced kill: the difference decides whether memory data lingers on a host that runs self-hosted Claude Managed Agents sessions. A worker that completes teardown removes the session's local memory files. One that is terminated abruptly leaves them behind on infrastructure you manage. The files in question are the memory store's working copy, located under `/mnt/memory/`; the store itself remains hosted by Anthropic in either case.